**Q: How does a plugin's slash command find files that ship inside the plugin?**

Through `${CLAUDE_PLUGIN_ROOT}`. Claude Code plugin commands, meaning slash commands bundled with a plugin, have access to this environment variable, and it resolves to the plugin's absolute path. The command-development skill in the plugin-dev plugin lists four purposes for it: referencing plugin files portably, executing plugin scripts, loading plugin configuration, and accessing plugin templates.

You write the variable at the start of the path and continue with the location inside the plugin. This line, for instance, includes a reference document bundled with the plugin:

```markdown
@${CLAUDE_PLUGIN_ROOT}/docs/reference.md
```